**`CLAUDE_CODE_API_KEY_HELPER_TTL_MS`**

`CLAUDE_CODE_API_KEY_HELPER_TTL_MS` is a Claude Code environment variable that sets the interval at which credentials should be refreshed when you use `apiKeyHelper`. The value is a number of milliseconds, so one hour is written as `3600000`. Export it in your shell before launching `claude` to apply it for that terminal session:

```bash
export CLAUDE_CODE_API_KEY_HELPER_TTL_MS="3600000"
claude
```